**Clearing out an MCP task that holds sensitive data**

When a task contains sensitive data, waiting for its retention period to lapse is not the recommended approach. The party that requested the task SHOULD remove it promptly and explicitly, although the receiver running it is free to refuse or to lack deletion support. This guidance comes from SEP-1686 (Tasks, created 2025-10-20), which preserves the Model Context Protocol's experimental `2025-11-25` tasks feature as a historical record. In that design the post-completion retention period is `keepAlive`, measured in milliseconds, and the explicit removal request is `tasks/delete`.